**The `RBACGroup` object returned by Create RBAC Group**

`RBACGroup` is the object that the Claude API returns from `POST /v1/organizations/rbac_groups`, an endpoint for Claude Enterprise organizations only. It has seven fields: `type`, `id`, `created_at`, `name`, `role_ids`, `source_type` and `updated_at`. The `type` field gives the object type and is always `"rbac_group"` for RBAC Groups.

```json
{
  "id": "rbac_group_012rppKaSVsmTo6NqRDXQXNF",
  "created_at": "2024-10-30T23:58:27.427722Z",
  "name": "Engineering",
  "role_ids": [
    "rbac_role_016J8xVtKpDq3Wy9ZmN2hR4s"
  ],
  "source_type": "direct",
  "type": "rbac_group",
  "updated_at": "2024-10-30T23:58:27.427722Z"
}
```